Before an individual subscriber can route monthly Claude API credits into a Claude Console organization, they need to be Admin or Billing there. With that role in hand, they pick the organization in the **API credits** section on claude.ai, and the act of linking accepts the program terms. On Claude Max and Claude Ultra plans, that section is found under **Settings > Billing**.